# Anatomy of a Claude Managed Agents session trace

A Claude Managed Agents session runs its agent loop on Anthropic's infrastructure, so its OpenTelemetry trace combines spans from two emitters. The Claude SDK emits one span per Sessions API request from inside your process. The Claude API emits spans for the work done on its side and sends them to a telemetry destination registered in the Console. Both kinds are in beta, so names and attributes can change between versions, and API spans are available on the Claude API only.

The first span to read is the SDK's `anthropic.sessions.create`. It records `anthropic.session.id`, `gen_ai.agent.id`, `gen_ai.agent.name`, `gen_ai.request.model` and `anthropic.session.environment.id`. The session ID repeats on later SDK and API spans for that session, which makes it the key for viewing one session across requests and traces. Adding it to your own spans brings them into the same query.

Below the request sits the API's `anthropic.session.turn` span, marked `gen_ai.operation.name=invoke_agent`. It covers one agent turn on one thread (one agent's conversation within the session), from running to idle. The request that started the turn is its parent: `sessions.create` when the session was created with `initial_events`, and `sessions.events.send` for later messages and tool results. Since `sessions.create` returns once the turn begins, the turn span outlasts the request span above it. Its `anthropic.session.turn.stop_reason` equals the stop reason on the idle event: `end_turn`, `requires_action` or `retries_exhausted`.

Tool spans inside a turn are named by tool type. `anthropic.tool_use <name>`, such as `anthropic.tool_use bash`, is a prebuilt-toolset tool that the API ran in the environment, the container where the agent's tools execute. `anthropic.mcp_tool_use <name>` is an MCP tool and carries `anthropic.mcp.server.name`.

Finally, the SDK's `anthropic.sessions.events.stream` spans finish with status UNSET. An event stream has no natural end, so closing one counts as a cancel, and only ERROR deserves an alert.